Kenji writes grant proposals for a community orchestra and keeps his drafts in Zoom's document product. He wants Claude to read those drafts and create new files, and he wonders how to tell whether that part of his setup is connected.

The partner-built Zoom plugin in Anthropic's knowledge-work-plugins repository handles documents through a dedicated Zoom Docs MCP server. The plugin's zoom-mcp runbook, a preflight checklist, says that a client connected to this dedicated server should see two tools: `create_file_with_content` and `get_file_content`.

Kenji therefore looks at the tools his client shows and confirms both names are there. The runbook lists them separately from the tools it expects on the Zoom MCP server, which are `recordings_list`, `search_meetings`, `get_meeting_assets` and `get_recording_resource`. The Docs server also has its own token variable, `ZOOM_DOCS_MCP_ACCESS_TOKEN`.